**dpa-review (privacy-legal plugin)**

`dpa-review` is a skill in the privacy-legal plugin, also called the Privacy Counsel Plugin, in Anthropic's GitHub repository anthropics/claude-for-legal. It reviews a Data Processing Agreement (DPA) against the team's own DPA playbook, the set of positions recorded in the plugin's configuration. The skill detects whether the user's organization is acting as processor or as controller and applies the half of the playbook that matches that role. Like every output of the plugin, the review is a draft for attorney review and not a legal conclusion.